The G2 MCP server is listed as a plugin on the Claude marketplace under the tagline "Bring real buyer signals into AI workflows." According to that listing, the server takes two kinds of information from the G2 platform, real-time Buyer Intent and review insights, and brings them into AI workflows. The listing page carries an "Add to Claude" link.